**Q: I run Claude Code with `--safe-mode` and get no `CLAUDE.md`. I take it `AGENTS.md` doesn't slip in as a fallback either?**

Right, it doesn't. Where the Claude Code engine loads no instruction files, the built-in agents-md plugin, which otherwise reads `AGENTS.md` as project instructions, finds none in its directory walk and adds none. This holds for `CLAUDE.md` and `AGENTS.md` alike.

Three cases lead there: `--bare` without `--add-dir`, `--safe-mode`, and `CLAUDE_CODE_DISABLE_CLAUDE_MDS`. The plugin itself has not been turned off in these cases, since no CLI mode turns it off. It simply has no files to add.